A cooperative that has used a crop-advisory assistant for months no longer appears on the latest list of eligible companies, and the product's developer wonders whether to cut it off. Two new farms are also waiting to sign up.

The product is built on the Claude API and offers Enterprise Frontier Safeguards (EFS), for which Anthropic's eligibility list comes out in versions. The platform checks for a new version and applies it to customers that it hasn't marked as eligible yet, which here means the two new farms.

The cooperative is a different case. It was eligible when the platform first served it with EFS, so it stays eligible even though it has since come off the list. The one exception is Anthropic telling the platform otherwise. Dropping off a newer version of the list is therefore no reason to stop serving it.